**Q: Our board wants a formal document, but the website needs something lighter. Do I need two separate Claude chats for our AI policy?**

No, one prompt can request both. When you ask Claude for an AI usage policy, name the file formats you want and who each is for. The example prompt in Claude Academy's "Generate an AI policy" use case ends this way:

"I need a comprehensive policy document (Word) and a simpler version for our website (md). Make these professional and board-ready with sophisticated formatting."

Here "md" is short for Markdown, the format requested for the simpler web version. The Word document carries the full policy in a form fit to put in front of a board, and the Markdown file is the pared-down version for the organization's site.